A company offering Enterprise Frontier Safeguards (EFS) to customers may meet conflicting statements about when and where Anthropic personnel's access to data gets recorded in the Compliance API. One set of rules is general, another belongs to the EFS guide's check of this record, and a third is written per workspace for the organization carrying customer traffic. On Claude Platform, Claude Platform on AWS, and Claude Models on Google Cloud (Anthropic managed), the third set wins any disagreement: the workspace-level Access Transparency rules.